Suppose your team self-hosts Claude Managed Agents on Microsoft Foundry and wants a model that didn't exist when the server version was released. The server has to be told about that model in its settings, and the same holds for Claude Models on Google Cloud (Google managed). An account that refers to the model by its Claude API ID still needs a mapping, from that ID to the same ID. For the `vertex` and `foundry` providers, the mapping belongs in `model_id_overrides`, followed by a server restart.